WIF stands for Workload Identity Federation, the Claude Platform feature that lets a workload authenticate to the Claude API with an identity token from your own identity provider. Those tokens are short-lived. Three concepts make up a WIF setup: service accounts, federation issuers and federation rules. SPIFFE, the CNCF standard for issuing identity to workloads, shows how they fit together. You register the issuer of the workload's tokens as a federation issuer and write a federation rule that matches the workload's identity. The workload then presents its token to Anthropic's token-exchange endpoint.